**What does a watchlist report from the Common Room plugin look like?**

The watchlist skill in the Common Room plugin (anthropics/knowledge-work-plugins) gives Claude a template. Its heading names the window, meaning the period checked, and below it come two tables and a list:

```
## Watchlist — [window]

### Act on these
| # | Account / Contact | What changed | When | Why it matters | Next step |
|---|---|---|---|---|---|

### Champion moves
| Contact | From | To | New title | Role started | Fit | Next step |
|---|---|---|---|---|---|---|

### Also changed
[One line per account with a smaller change]
```

"Act on these" covers the account or contact, what changed, when, why it matters and the next step. "Champion moves" tracks people who switched companies. "Also changed" gives each account with a smaller change a single line.